An engineer at a game studio starts an agent on Friday evening to port old level scripts to a new format, then leaves it alone. On Saturday morning the work has stopped partway, about six hours after the last message anyone sent.

The studio runs Claude Managed Agents on Claude Platform on AWS, the Anthropic-operated service reached through an AWS account. There, a session can run autonomously, meaning with no user events arriving, for up to 6 hours. Past that point it needs reauthentication before it carries on.

The fix is to send the session any user-role event, which is all that reauthentication takes. For long unattended jobs, the studio's controlling application should be ready to send such an event when the limit is reached. This rule is one of the ways Claude Platform on AWS differs from first-party Claude Managed Agents.